Anything past the 500th character of a denial message never reaches the reader. That limit applies when an AI security server, the endpoint a Claude Enterprise organization runs to approve or block requests through Inference hooks, turns a request down and explains why. The reader is the person whose request was stopped, so a couple of sentences with the fix placed first make the best use of the space. The field that holds this explanation is `deny_reason`.